Grace has three Claude Code sessions that message each other about a game she is building. After updating, an incoming message shows only a single line, and she thinks the rest was cut off. She nearly asks the other session to resend it in smaller pieces.

Nothing is missing. Claude Code 2.1.247 (August 26, 2026) changed cross-session peer messages, meaning messages one session sends to another, to collapse by default into a one-line preview:

```
Message from @<sender>: <first line>
```

The preview names the sender and shows the message's first line. Pressing Ctrl+O expands the full body. Grace can skim the previews while she works and press Ctrl+O whenever a message deserves a complete read, with no need for a resend.